**What `identity_token_provider` takes off an AKS workload's hands**

`identity_token_provider` (its Python name) is the Anthropic SDK option through which a workload supplies the identity token for Workload Identity Federation. For an Azure Kubernetes Service (AKS) pod on Entra Workload Identity, that token is the Microsoft Entra access token. Once the option is set, the SDK performs the second hop, the exchange at `POST /v1/oauth/token`, and runs the refresh loop for the resulting Anthropic access token. In SDKs where the option accepts a token provider, the provider is called again at each refresh.